**Two macOS options in Anthropic Sandbox Runtime compared**

On macOS, Anthropic Sandbox Runtime (`srt`) confines processes with `sandbox-exec`. Two options re-enable access to system services that some programs need, and they differ in what they give up.

| | `enableWeakerNetworkIsolation` | `allowAppleEvents` |
|---|---|---|
| Re-enables | Access to `com.apple.trustd.agent` | Sending Apple Events and Launch Services open requests |
| Needed by | Go programs verifying TLS certificates via the macOS Security framework | `open`, `osascript` and URL-opening helpers |
| Cost | A potential data exfiltration vector through the trustd service | Removal of code-execution isolation |
| Enable only when | Go TLS verification is required | Sandboxed commands genuinely need to open URLs or applications |

An example of a case that calls for `enableWeakerNetworkIsolation` is using `httpProxyPort` with a MITM (man-in-the-middle) proxy and a custom certificate authority.

The `allowAppleEvents` option works by adding these permissions:

- `(allow appleevent-send)`
- `(allow lsopen)`
- mach-lookups for `com.apple.coreservices.appleevents`, `com.apple.CoreServices.coreservicesd` and `com.apple.coreservices.quarantine-resolver`

Once they are allowed, a sandboxed command can launch arbitrary applications with no user prompt, and the launched applications run entirely outside the sandbox. For that reason the `srt` README says the option removes code-execution isolation and does not merely weaken it.

TCC automation consent, a macOS consent control, offers partial cover at most. It additionally gates scripting of applications that are already running via Apple Events, but it does not gate launching an application via `open`.